The Claude Code security-guidance plugin degrades in a defined way when its first-run install of the Claude Agent SDK fails, or when the available Python is older than 3.10. On first-party authentication, the commit review still runs, but as a single-shot review instead of the agentic one. On a third-party provider such as Amazon Bedrock or Google Cloud's Agent Platform, the model-backed reviews need the SDK themselves, so they skip. When an older Python is the cause, the plugin shows a one-time notice.